**Q: What does "active" mean for a CA on a Claude Enterprise MCP tunnel? I've generated a replacement root and signed a server cert with it, but I haven't added that root yet.**

Then the new root isn't active yet. A certificate authority (CA) is active on an MCP tunnel in Claude Enterprise when three things hold: it has been added to the tunnel, it isn't revoked, and it isn't expired.

A server certificate that you issue must be signed directly by such a CA. Yours misses the issuer requirement until the replacement root is added. The word "directly" counts too: the active CA itself has to sign the server certificate, so a signature from an intermediate beneath that root doesn't qualify.